`client.Beta.Organization.IPAllowlist`, a beta resource of the Anthropic Go SDK (anthropic-sdk-go), handles an organization's IP allowlist. Its `Get` method sends GET /v1/organizations/ip_allowlist to read the allowlist, and its `Update` method sends POST /v1/organizations/ip_allowlist to change it. The return type of both is `*anthropic.BetaIPAllowlist`, paired with an error.

```go
client.Beta.Organization.IPAllowlist.Get(ctx context.Context, query anthropic.BetaOrganizationIPAllowlistGetParams) (*anthropic.BetaIPAllowlist, error)
client.Beta.Organization.IPAllowlist.Update(ctx context.Context, params anthropic.BetaOrganizationIPAllowlistUpdateParams) (*anthropic.BetaIPAllowlist, error)
```